An onboarding script at a real-estate listing platform fails partway through. It was creating a workspace for a brokerage that holds its own storage bucket, and the response came back with `baa_confirmation_required`.

On Claude Platform, when an Admin API request to create a customer-linked workspace with Enterprise Frontier Safeguards (EFS) returns `baa_confirmation_required`, the workspace should be created in the Claude Console instead.

An Organization Admin goes to the Workspaces page in the Console and follows **Create workspace**. There, the admin selects **Use this workspace exclusively for one of your customers** and **Enterprise Frontier Safeguards**, picks the brokerage's bucket for both storage settings, and adds the brokerage's key if one was registered. The script can catch this response and hand that customer to an admin for the Console steps.